# `ValueError` or `APITimeoutError`: telling two long-request failures apart

Long Claude API calls made with the Anthropic Python SDK can fail with either of two exceptions. They have different causes.

| | `ValueError` | `APITimeoutError` |
| --- | --- | --- |
| Trigger | A non-streaming request is expected to take longer than approximately 10 minutes | A request times out |
| Based on | The SDK's expectation of the duration | A timeout being reached |
| Related setting | Disabled by `stream=True`, or by overriding `timeout` on the client or the request | Timed-out requests are retried twice by default |

**Default limits.** A non-streaming request, which waits for the whole response, times out after 10 minutes. A stream that has already started is measured differently: it fails after 5 minutes pass with no data.

**After a `ValueError`.** Either remedy in the table removes the error. Overriding `timeout` leaves the request non-streaming, however, and some networks might drop connections that stay idle for a while. The request can then fail or time out with no response from Anthropic. For this reason, a large `max_tokens` value without streaming is best avoided, and the streaming Messages API is the option to consider for longer-running requests.

**After an `APITimeoutError`.** Compare the timeout with how long the request should take. If the expected latency of a non-streaming request exceeds the timeout, the client closes the connection and tries again, never having received a response.

**Built-in mitigation.** The SDK sets a TCP socket keep-alive option, which reduces the impact of idle connection timeouts on some networks. Passing a custom `http_client` to the client can override that option.